**Authentication for List Federation Issuers**

The Claude API's List Federation Issuers endpoint (`GET /v1/organizations/federation_issuers`), which lists the federation issuers in an organization, requires an OAuth access token that has the `org:admin` scope. The token is sent as a bearer credential in the `Authorization` header. Admin API keys are not accepted by this endpoint, so a script that lists issuers has to obtain the OAuth token first, either with `ant auth login --scope org:admin` or through a workload identity federation rule.